**Removing a key-value pair from an environment**

Deleting one of the user-provided key-value pairs on a Claude API environment is done by sending that key with null or an empty string as its value. Either form removes the key. In this body, where `team` and `stage` are example keys chosen by the user, both are deleted:

```json
{"metadata": {"team": null, "stage": ""}}
```

The pairs live in the `metadata` parameter of the beta Update Environment method.